**Three conditions that decide whether default sign-in is enough**

Check the identity provider (the OAuth authorization server) behind a tunneled MCP server in Claude Enterprise. Is it public? Are the endpoint URLs it publishes public? Is it free of a source-IP allowlist that blocks Anthropic's outbound IP addresses? Three yes answers mean the extra setup can be skipped. Default sign-in from Claude fails when a private server advertises internal hostnames, as most do, or when a public server's allowlist shuts Anthropic out. Both are solved by routing Claude's authorization server calls through the MCP tunnel as well.